Server-side fallback has beta status on two platforms: the Claude API and Claude Models on Google Cloud (Anthropic managed). The feature retries a refused request on another model, and the beta header `server-side-fallback-2026-07-01` switches it on. A platform that doesn't take the `fallbacks` field rejects the request with a 400 error:

```text
fallbacks: Extra inputs are not permitted
```

On such a platform, use client-side fallback to get refused requests retried.